Running outside the sandbox does not exempt a tool from the network policy in Claude Managed Agents. The two web tools execute on Anthropic's servers, and a developer might expect a deny-by-default environment to leave them alone. Under `limited` networking, though, `web_search` omits any result whose host is unmatched, and a `web_fetch` call for a URL on an unmatched host hands the agent an error result. The list that both tools are matched against is the environment's `allowed_hosts`.